**Someone on my team mentioned "tool search" for our Claude agent. Is that a real feature or just a pattern people build themselves?**

It is a real feature. Tool Search is one of the tools on Claude Platform, in the same family as the Bash tool, the Text Editor tool and the Memory tool. It has its own setup, so adopting it means configuring Tool Search specifically.

Before you add it, know that Tool Search interacts with the cache. If your agent depends on caching, treat that interaction as part of the adoption decision and check it at the same time as the setup. Anthropic also gives guidance on when to use Tool Search, which helps you judge whether your agent is a fit.